**Q: We manage both Macs and Windows PCs running Claude Desktop on 3P. How do I push the Claude Code `autoMode` managed settings through a profile or the registry?**

The `autoMode` block, which tunes the Auto mode safety classifier, takes a different form on each platform.

On macOS, a configuration profile for Claude Code uses the same keys as `managed-settings.json`. Write nested settings as dictionaries and lists as arrays, so `autoMode` becomes a dictionary and `environment` an array.

On Windows, a registry policy holds the file's JSON. Put it in the `Settings` value under:

```
HKLM\SOFTWARE\Policies\ClaudeCode
```

If a device already has a managed-settings file, profile, or `HKLM` policy, add the block there, because by default Claude Code reads most keys from one managed source.